`GET /v1/organizations/analytics/projects`, the beta Get Project Usage endpoint of the Claude API, reports on one kind of project only: those in the new projects experience. Classic projects never appear in its results, because `/apps/chat/projects` reports them instead. Like its metrics, this scope applies to Claude Enterprise organizations calling with an API key that has the `read:analytics` scope.